Every month, a senior bookkeeper named Tomás re-explains the same quirks of each client before work can start, and his colleagues can't easily see how far a job got. He wants instructions and progress to carry over from one round of work to the next.

The listing for Meridian Connector for Xero, a plugin in the Claude marketplace that delegates work to Meridian Starter from Claude or Cowork, addresses both points. According to the listing, the connector works across a firm's authorized Xero clients using reusable checklists and client-specific context. It keeps progress and client-specific instructions available for the next run, where the team can review and reuse them. For Tomás, that would mean a checklist that is used again across clients, with each client's own instructions kept alongside the work. The scope is limited to the Xero clients that his firm has authorized.